A meal-kit company sorts a week of survey comments by sentiment in one bulk job. The task is simple, and the developer wants to ask the model for a light touch on each comment. He is unsure whether such a setting is accepted in bulk submissions.

A request in the Message Batches API, which processes Claude requests asynchronously, can set an effort level. In the Anthropic Python SDK it goes in `output_config`, inside `MessageCreateParamsNonStreaming`:

```python
Request(
    custom_id=f"classify-{i}",
    params=MessageCreateParamsNonStreaming(
        model="claude-haiku-5-5",
        max_tokens=1024,
        output_config={"effort": "low"},
        messages=[{
            "role": "user",
            "content": f"Classify as positive/negative/neutral (one word): {text}"
        }]
    )
)
```

`output_config={"effort": "low"}` sits beside `model` and `messages` among the request's own parameters. Here it is paired with `max_tokens=1024` because Claude Haiku 5.5 (`claude-haiku-5-5`) thinks by default and that thinking counts toward `max_tokens`.